**A valid token that doesn't sign in**

Jonas, a product lead at a games studio, stored a token so that his agent can reach the team's issue tracker, Linear. The token is correct, but the agent still can't authenticate.

He stored it as a credential in a vault, which holds secrets for Claude Managed Agents. According to the troubleshooting list in the launch-your-agent Claude Code skill, vault MCP authentication fails when the credential's `mcp_server_url` doesn't point at the same server as the agent's `mcp_servers[].url`. A credential looks like this:

```json
{"display_name":"Linear key","auth":{"type":"static_bearer","mcp_server_url":"https://mcp.linear.app/mcp","token":"..."}}
```

The two URLs are normalized before matching, so case and a trailing slash are ignored. A different path, subdomain or non-default port breaks the match. For example, `…/sse` and `…/mcp` will not match. Jonas should compare both URLs on those three parts and make them agree.